One error type covers two different situations in self-hosted Claude Managed Agents, so read the wording before you choose a fix. A turn can stop because the primary thread made 500 straight tool-calling replies that no worker or client answered, or because replies had no room left while making a tool call. The second situation calls for splitting your request into smaller pieces. You can recognize it by a `tool_use_limit_reached_error` whose message opens with `This turn stopped because 5 model responses`.